**Q: I'm reviewing a teammate's MCP config for our Claude Code plugin. Is there a standard list of things to look over?**

The mcp-integration skill in the plugin-dev plugin has a six-item configuration checklist for a Model Context Protocol (MCP) server:

1. The server type is specified: stdio, SSE, HTTP or ws.
2. The type-specific fields are complete, meaning `command` or `url`.
3. Authentication is configured.
4. Environment variables are documented.
5. Connections use HTTPS or WSS, not HTTP or WS.
6. Paths use `${CLAUDE_PLUGIN_ROOT}`.

On the second item, the skill's examples give a local stdio server a `command` and give hosted SSE and HTTP servers a `url`.